**How big is the tax engine behind TurboTax?**

Intuit's tax engine codifies more than 100,000 pages, which include descriptions and interpretations of the tax code. It also covers more than 15,000 federal tax forms and state tax forms for individual and business filers in the U.S. These figures come from Anthropic's case study on Intuit, which explains that Intuit pairs this tax knowledge engine with Claude's natural language capabilities to produce generative AI-powered explanations for TurboTax customers as they file.